In Claude Desktop on third-party (3P), the output of one project thread can put a different thread to work without any prompt to the user. Since 20.24353.0, Claude steers existing threads unprompted, from the project chat or another thread, in **Manual** and **Accept edits** mode, and no value of the Auto setting prevents it. Since 20.12914.0, Claude has also launched and steered threads unprompted in those modes during the turns the app starts by itself. Stopping the unprompted launches takes setting `autoModeEnabled` to `false`.